**Building footnote-style references into a Claude app**

Suppose a chat interface should place markers like [1] and [2] after Claude's statements and list the quoted passages with their documents underneath. Other designs might link straight to a document or highlight the cited passage where it appears, which builds trust through transparent sourcing. All of these displays draw on the same input: the structured citation data in a Claude API response with citations enabled. Each citation supplies `cited_text` and `document_title`, the two values needed for a line in a reference list.